Worried that the first connection check would arrive without credentials, a developer at a landscaping franchise added a shortcut: her Claude request screener waves through any call that has no signature headers.

The shortcut should go. Enabling Inference hooks, which only Claude Enterprise organizations can use, requires a signing secret, and the setup flow creates it before the first **Test connection**. That test is therefore signed, like every request Anthropic sends once the secret exists. An AI security server, the HTTPS service that returns allow or deny verdicts, should reject anything that arrives unsigned.

There is one exception. An organization that turned Inference hooks on before the secret was required keeps sending unsigned requests until its administrator generates one. Its server accepts them only until the administrator confirms that the secret exists, and rejects them from then on.